App Attest tokens for the Claude API contain no end-user identity. What App Attest establishes is which iOS or macOS app is calling, namely a genuine build of the registered app. It says nothing about who is holding the device. A developer who needs behavior that differs from one user to another has to handle that logic in the app itself.